Two teams at a logistics firm are merging their tool definitions into one agent that calls the Claude Messages API. The engineer in charge of alerting wants the dashboard to label tool-related errors by their exact codes, and he needs the strings spelled correctly. The API defines two tool error-detail objects he can match on. `ToolNameConflictErrorDetails` has the `error_code` `"tool_name_conflict"`, and `ToolReferenceUnresolvedErrorDetails` has the `error_code` `"tool_reference_unresolved"`.

```json
{"error_code": "tool_name_conflict"}
```

```json
{"error_code": "tool_reference_unresolved"}
```

In both objects, `error_code` is the only field, and its value is fixed for that object. He adds two dashboard labels, one keyed to each string, so a tool name conflict and an unresolved tool reference are counted separately.